The beta header `mid-conversation-system-clear-at-2026-08-21` must accompany Claude Messages API requests that use turn-scoped system messages, which are system-role messages that reach the model for one turn only. In the Python SDK it is passed as `betas=["mid-conversation-system-clear-at-2026-08-21"]` to `client.beta.messages.create`. The beta has no separate compatibility list: it is offered on the same models and platforms as other mid-conversation system messages. Those models include `claude-opus-5-6`, `claude-sonnet-5-6`, `claude-sonnet-5-5`, `claude-haiku-5-5` and `claude-opus-4-8`.